Clinical Trial Forecast is a skill in the Life Sciences Marketplace for Claude Code (anthropics/life-sciences), with the plugin ID `clinical-trial-forecast@life-sciences`. It estimates the probability that a registered clinical trial meets its goal. Along with that number it supplies a cited report and the simulation model that stands behind the estimate. The skill runs in Claude Science.